**Q: Exact paths for machine-wide skills in Claude Desktop Code sessions? We have all three OSes.**

These are enterprise skills, which you install once on a machine for all of its users. Each skill's `SKILL.md` goes at the path for that machine's platform:

- **macOS**: `/Library/Application Support/ClaudeCode/.claude/skills/<skill-name>/SKILL.md`
- **Linux**: `/etc/claude-code/.claude/skills/<skill-name>/SKILL.md`
- **Windows**: `C:\Program Files\ClaudeCode\.claude\skills\<skill-name>\SKILL.md`

Pick the path by the machine where the session runs. For local sessions that is each user's computer, and for SSH sessions it is each remote host. A Windows user connecting over SSH to a Linux host needs the skill at the Linux path on that host.